After wiring Claude into a hotel's booking system, a developer wants to give every feature of the guest tablet the same treatment. The remaining ones translate the breakfast menu, answer a single question such as "what is a continental breakfast?", and suggest a three-word greeting for the lock screen.

None of them needs Claude's tool use, the mechanism by which the model requests an operation and gets the result back. It is the wrong choice in three situations. First, the model can answer from training alone, as with translation, summarization and general knowledge. Second, the exchange is one-shot Q&A with no side effects, so a tool has nothing to run. Third, tool-calling latency would dominate a trivial response, since each call adds at least one round trip. For these tablet features, a plain Claude API request without a `tools` array does the job.